A mobile developer had just finished a refactoring in the Code tab of Claude Desktop and owed her team a short presentation about it. Her habit was to copy summaries from the session into a separate presentation program.

For third-party (3P) deployments, Claude Desktop v20.3155.1 (2026-12-24) added slide decks and designs to local Code sessions, with the commands `/design` and `/slides`. They are offered where the administrator has `artifactsEnabled` on together with `artifactsDesignEnabled`, `artifactsSlidesEnabled`, or both. Her company had these settings on and her session ran on her own computer, so she typed:

```
/slides
```

Claude asks before it saves a deck or a design. Small changes to one that it saved in the same session, such as a corrected heading, don't need another approval.